Two teammates run the same agent script against a game studio's tooling project. On one machine the project's hooks fire and its skills appear. On the other they are missing, and saved conversations get filed under a different project. The second teammate launches the script from a parent folder.

In a Claude Agent SDK session, the working directory affects more than where files are found. Claude Code reads it to determine three things: which project's settings and hooks (callbacks at lifecycle points) load, where session skills are discovered, and which project a stored session belongs to. Because the directory defaults to that of the calling process, the launch folder changed all three. Setting the `cwd` option, spelled the same in TypeScript and Python, to the project's path gives both teammates the same working directory wherever they start the script.